**Q: How do I hook GitHub's MCP server up to a Claude Managed Agents agent in Python? Which arguments does it go in?**

It takes two entries in the Python SDK call `client.beta.agents.create`. The `mcp_servers` list declares the server with type `url`, the name `github` and the endpoint `https://api.githubcopilot.com/mcp/`. The `tools` list then gets an `mcp_toolset` entry whose `mcp_server_name` matches the server's `name`.

```python
agent = client.beta.agents.create(
    name="GitHub Agent",
    model="claude-opus-5-6",
    mcp_servers=[{
        "type": "url",
        "name": "github",
        "url": "https://api.githubcopilot.com/mcp/",
    }],
    tools=[
        {"type": "mcp_toolset", "mcp_server_name": "github"},
    ],
)
```

No credential appears in this definition. The GitHub MCP OAuth credential is stored in a vault, which you attach later through `vault_ids` on `client.beta.sessions.create`.